Lena studies soil microbes and works across several machines. Her laptop holds field notes, a lab server holds sequencing reads, and a collaborator's cluster has more data. She would like one conversation to cover as much of this as possible.

How far a single Claude Science chat reaches depends on the connection type. One chat can use both her own computer and a machine connected with remote control, the method that links a machine over HTTPS with one command and runs code in a sandbox. That covers the laptop plus the lab server.

Running jobs on more than one server or cluster in the same chat calls for SSH, connected from the Claude desktop app. Over SSH, Claude runs shell commands as Lena with no sandbox, and her computer must stay awake with the app open while Claude works.